After changing the parameters of a hand-written helper in the anthropic-sdk-python repository, a contributor sees CI pass and concludes nothing broke. The checks don't cover his case.

CI runs two breaking-change checks against a base: the `breaking-change-baseline` tag when the repository has one, otherwise `main`. With neither, the job skips. `scripts/detect-breaking-changes.py` flags public symbols removed since the base. `scripts/detect-breaking-changes` checks out the base's `tests/api_resources`, `tests/test_client.py` and `tests/test_response.py`, then runs `./scripts/lint` to see whether those old tests still type-check against the branch.

Neither check sees a changed signature in a hand-written helper. The repository's CLAUDE.md puts that job on the contributor, so he has to call out the signature change himself.